Sixty seconds is the fallback wait in the Anthropic Python SDK's error-handling pattern for Claude API rate limits, and it applies only when the response names no wait time of its own. When the response does name one, the value is a count of seconds in the `retry-after` header. Code reaches that header through the caught exception: `anthropic.RateLimitError` exposes the HTTP response as `e.response`.

```python
try:
    message = client.messages.create(...)
except anthropic.RateLimitError as e:
    seconds = int(e.response.headers.get("retry-after", "60"))
    print(f"Waiting time: {seconds}s")
```